`include_archived`, `created_at_gte` and `created_at_lte` are the filters accepted by the `list` operation for memory stores in Claude Managed Agents. Memory stores are a public beta feature: workspace-scoped collections of text documents that persist across sessions. The first filter concerns archived stores, and the other two bound the creation time from below and above. Besides `list`, stores support `retrieve`, `update`, `delete` and `archive`, and archiving has no reverse operation.